SEP-1763, titled "Interceptors", is the specification proposal that motivates the Model Context Protocol (MCP) Interceptors Working Group. It is filed as issue 1763 in the `modelcontextprotocol/modelcontextprotocol` repository on GitHub. The group's charter dated 2026-04-21 listed it with the status Draft and its champion as TBD. Interceptors, the proposed validators and mutators for context operations, were therefore not yet an accepted MCP primitive at that time.